At a payroll software company, GitHub rules block direct pushes to `main`. The workflow that syncs support-agent files to the Claude API finishes its work, but its final push is rejected.

That push carries `claude-lock.json`, the lockfile in which the `ant` CLI command `ant apply` (version 1.30.0 or later) records resource IDs. If it never reaches the default branch, the next run creates new resources again, or refuses to apply if the first run also updated a resource.

The fix has two parts. First, add a GitHub App to the ruleset's bypass list, so the app is allowed to push to the branch. Second, set `token` in the workflow's `actions/checkout` step to that app's installation token. With both in place, the workflow can push its lockfile commit to `main` while the rules stay on.